**When Claude stopped clicking through forms**

Bea, an office manager at a property company, had Claude click through supplier forms on her own computer until one morning it no longer could. Her administrator suspects an organization-wide switch and wants a record of it.

That switch is the "Computer use" setting. It decides whether members whose role allows it may let Claude see the screen and use the mouse and keyboard of their own computer. Changes to it show up in the Compliance API activity feed, `GET /v1/compliance/activities`, as update type `claude_computer_use_enabled` (`ClaudeComputerUseEnabled`) in the `updates` array of a `ClaudeOrganizationSettingsUpdated` activity.

```json
{
  "type": "claude_computer_use_enabled",
  "current_value": false,
  "previous_value": true
}
```

The boolean `current_value` gives the setting immediately after the change and is always set. Bea's role matters too, since the setting only covers members whose role allows computer use.